Driving an agent forward and carrying out its tool calls are handled in separate places on Claude Platform's Managed Agents, which is in beta. Tool calls need a workspace, so every session (one run of a persisted agent config) gets a container provisioned for it, and the tools run there. The loop that drives the agent is kept out of that workspace. Anthropic runs it on what is called the orchestration layer.